**Change ticket: replace one authentication token used by Inference hooks**

*Context.* Our Claude Enterprise organization sends verdict requests through Inference hooks to an AI security server, which answers allow or deny before Claude processes the content. We use three of the 16 available **Custom request headers**, the static headers attached to every verdict request so the server can authenticate the caller. Only the value of `X-Gateway-Token` is changing.

*Preparation*

1. Collect all three values, not just the new one. Stored values are encrypted and write-only, the dialog box shows only names, and saving any header change requires re-entering every value.
2. Confirm that the new token is printable ASCII.

*Execution*

3. Click **Edit** to open the endpoint dialog box and leave **Endpoint URL** alone. Changing it clears all stored header values so that credentials never go to a new destination, and they must then be re-entered.
4. Type the three values into the form.
5. Click **Test connection**. It sends a synthetic prompt using the URL and headers in the form at that moment, not the saved ones, which is why step 4 comes first.
6. Record the verdict and the round-trip time. A deny can reveal a deny-everything default on the server. The time covers that one request on a new connection and includes the handshake.
7. Click **Save**.

*Limits of the evidence.* A pass shows that the server answered a prompt. The test contains no file frame, the request type used by file checks (beta), so it says nothing about whether the server inspects file frames or accepts large request bodies. Don't cite this ticket as proof of file handling.